# Removing a User from a Workspace with the Claude API

An organization on the Claude API groups its work into workspaces, and a user who belongs to a workspace is a workspace member. The Delete Workspace Member endpoint ends one such membership. It uses the HTTP `DELETE` method on this path:

```
DELETE /v1/organizations/workspaces/{workspace_id}/members/{user_id}
```

The path reads from the container to the person. First comes `workspace_id`, a string holding the ID of the Workspace, and after `members/` comes `user_id`, a string holding the ID of the User. Both values are path parameters, so the URL itself identifies which membership goes away.

When the request succeeds, the API answers with HTTP 200 and a small JSON object of three fields:

```json
{
  "type": "workspace_member_deleted",
  "user_id": "user_01WxYzAbCdEfGhJkMnPqRsTu",
  "workspace_id": "wrkspc_01AbCdEfGhJkLmNpQrStUvWx"
}
```

The fields `user_id` and `workspace_id` are strings, and they carry the same names as the two path parameters. The third field, `type`, states what kind of object was deleted. For workspace members it has a single possible value, `"workspace_member_deleted"`, which is also its default. A program reading the response can therefore treat `type` as a constant label for this kind of deletion, while the two ID fields say which user and which workspace the result concerns.